# Briefing: the AI Meeting Assistant scenario for Zoom Meeting SDK Linux

**What it is.** Scenario 3 in the high-level scenarios guide for Meeting SDK Linux, shipped with the partner-built Zoom plugin in anthropics/knowledge-work-plugins, describes an AI Meeting Assistant. Its goal is real-time meeting analysis that covers sentiment, action items and summaries.

**Pipeline.** A real-time audio stream feeds transcription by AssemblyAI, a stage that also handles speaker diarization (labelling who spoke). The text then goes to AI analysis, attributed to Anthropic in the architecture, which includes sentiment analysis. The final stage identifies actions and generates a summary.

**Audio input.** A subclass of `IZoomSDKAudioRawDataDelegate` holds an AssemblyAI WebSocket client and an AI client for Anthropic or OpenAI. Its `onMixedAudioRawDataReceived` callback streams mixed audio to the transcription socket.

**During the meeting.** Every transcript line is appended to a running meeting context in "speaker: text" form. At 30-second intervals the AI analyzes that context, and the result is stored as an insight:

```cpp
std::string analysis = ai_client.analyze(meeting_context, {
    "extract_action_items",
    "detect_decisions",
    "identify_blockers"
});

meeting_insights.push_back(analysis);
```

**After the meeting.** The bot summarizes the context together with the insights, saves the summary to a database and emails it to the participants.

**Optional chat output.** The guide says that in-meeting chat is supported by some SDK versions only. A bot that wants to post insights therefore confirms that the chat controller exists and that sending is allowed before it sends anything:

```cpp
auto* chat_ctrl = meeting_service->GetMeetingChatController();
if (chat_ctrl) {
    if (chat_ctrl->CanSendChat()) {
        chat_ctrl->SendChatTo("AI detected action item: ...");
    }
}
```